An ended turn during a running async call is normal on the Claude Messages API. With async tools, the application answers a slow custom tool call with `status: "running"`, and Claude may then have something to tell the user. It says it and calls no tool, not even `wait`. The work has not ended at that point: when the slow tool finishes, the application sends its result in a new `user` message.